**Q: Our analysts each use Claude on their own, one request at a time, hooked up to their own tools. Where does that put us on Anthropic's maturity curve, and what's the next step?**

That pattern matches "Individual tasks", the first of four levels on the AI maturity curve in Anthropic's guide "The AI Investment Firm". The guide defines this level as people prompting Claude on single tasks, with connectors that link it to their own tools. The step it gives for moving up falls to senior people: they write the team's methods down as skills, so that the methods exist in a form everyone can run. That leads to the second level, "Team workflows", where the team's expertise is written as skills and plugins that everyone runs.